One minute is the finest resolution available for recurring runs in Claude Managed Agents (beta). The timing is written as a cron expression, such as `0 20 * * 5` for 8 PM on Fridays, and an IANA timezone name, such as `America/New_York`, says where that clock time applies. These values, along with `"type": "cron"`, make up the deployment's `schedule` field, shown here as a Python SDK argument:

```python
schedule={
    "type": "cron",
    "expression": "0 20 * * 5",
    "timezone": "America/New_York",
},
```